**Q: I spend my mornings in a metrics dashboard in Chrome. It'd be great to get Claude going on something while I'm looking at it, then handle the downloaded files on my computer afterward. Would I have to start over in the desktop app?**

You can continue the same session. With Claude Cowork in the cloud, click the Claude icon in your Chrome toolbar while the dashboard is open; the Claude in Chrome side panel starts a Cowork session directly. Later, pick up that session in Claude Desktop to work with the downloaded files.

If the task has Claude driving the browser, keep the desktop app open. The side panel is on all paid plans, and Enterprise plans need an owner to enable Claude in Chrome and Cowork in the cloud.